**The registration mechanism MCP marks as SHOULD**

Before authorization begins, a Model Context Protocol (MCP) client needs a client ID. The 2026-07-28 authorization specification recommends, at the SHOULD level, that two parties support a particular mechanism for this: the MCP client itself and the authorization server that issues its access tokens. The mechanism comes from the IETF draft draft-ietf-oauth-client-id-metadata-document-00 and is named OAuth Client ID Metadata Documents.